**Q: So I dropped my executor's effort to save a bit, and now it almost never asks its Claude advisor for anything. How do I get it consulting again?**

Restore the effort first. With the advisor tool (beta), lowering the effort of the executor, the model running the loop, can collapse the consult rate. In Anthropic's SWE-bench Pro measurements on earlier models, one pairing consulted on most tasks at default effort and on few at lowered effort. It then scored below the executor alone at its default effort.

If the executor rarely consults anyway, add a system prompt that asks for consultations and measure again. The prompt may not work: on 20 SWE-bench Pro problems, Anthropic's suggested prompt made no clear difference for Claude Sonnet 5.5.